**Project or Skill: which should I use in Claude?**

*I've used projects for months, and Skills seem to do the same thing, namely give Claude more context. I want our brand voice review done identically every time. Which one fits?*

Use a Skill. The short rule is that projects store knowledge and Skills perform tasks. A project is a knowledge hub for reference materials such as project specs, meeting notes, and research documents, and Claude draws on them in every conversation within that project. A Skill encodes how a task gets executed: the specific steps, their order, and the methodology. A brand voice review is a repeatable workflow that should run consistently, so it belongs in a Skill.